Owen, a contractor automating intake for an architecture practice, has never seen the client's ticket setup. He doesn't know which kinds of ticket exist or which boxes must be filled in.

Jira Cloud's REST API can tell him, through metadata endpoints listed in the `jira-api` skill of Anthropic's anthropics/claude-tag-plugins repository. `GET /rest/api/3/issue/createmeta/{projectKey}/issuetypes` lists the issue types available in a project. It is paginated, with the array under `.issueTypes`.

Before creating an issue, Owen should read `GET /rest/api/3/issue/createmeta/{projectKey}/issuetypes/{typeId}` for that type's required and available fields. It is also paginated, with the array under `.fields`, and each entry has the shape `{key, name, required, schema, allowedValues}`. The `required` and `allowedValues` entries show what his create body must contain and which values are allowed.

For an issue that already exists, `GET /rest/api/3/issue/{keyOrId}/editmeta` lists the editable fields, respecting screen configuration.